# Onboarding card: structured outputs for Python developers on Claude Platform

**What it is.** Structured outputs make Claude's responses follow a schema that code can parse. JSON outputs (`output_config.format`) shape the response, and strict tool use (`strict: true`) validates tool names and inputs.

**Where it runs.** Every model supports it through the Messages API (`/v1/messages`) on these platforms:

- Claude API
- Amazon Bedrock and Amazon Bedrock (bedrock-runtime)
- Claude Platform on AWS
- Claude Models on Google Cloud, both Anthropic managed and Google managed
- Microsoft Foundry

It is not available in Managed Agents.

**How to pass a schema in the Anthropic Python SDK, v1.0 and later.**

| What is passed | Result |
| --- | --- |
| Pydantic model as `output_format=Model` to `parse()` or `stream()` | Works unchanged with no beta header, since the SDK sends it as `output_config` |
| Schema dictionary as `output_format={...}` | Raises a `TypeError` |
| Schema dictionary through `output_config` | The replacement for the failing form |

**What happens to the schema afterward.** Whichever form delivers it, the JSON schema is cached for up to 24 hours since it was last used. The same holds for strict tool use, which shares the grammar pipeline.

**What happens to prompts and responses.** Structured outputs are eligible for zero data retention (ZDR) on a qualified basis, with restrictions for Covered Models. Prompts and responses processed with ZDR are not kept beyond the API response, with these exceptions: a model's own data retention requirements apply, or retention is needed to comply with law or combat misuse.